**Comparison: configure and inbox in the Instagram plugin for Claude**

The Claude marketplace lists a plugin named Instagram. It ships with an Instagram connector, the part that links Claude to the outside service and that connects to mcp.lia.im, and with two components called configure and inbox. The two components divide the work between the connection and the messages.

| | configure | inbox |
|---|---|---|
| Subject | The link between an Instagram account and Claude | Instagram direct messages (DMs) and comments |
| Tasks | Explains how to connect, checks whether the account is connected, covers disconnecting | Reads, triages and answers |
| Relation to the connector | Explains connecting the account through it | With it signed in, lists what is waiting, drafts replies and sends approved ones |

The configure component is intended for the moment when a user asks to set up, connect or configure the Instagram connection. Its described duties concern the state of the account link, from making it to removing it.

By contrast, inbox deals with content. Once the Instagram connector is signed in, it shows which conversations and comments have not yet been answered, prepares draft responses, and sends none but those the user approves. This matches the plugin's overall description, in which a person signs in with Instagram, sees their conversations and comments inside Claude, and sends the replies they have accepted.